**`Opus is experiencing high load`**

`Opus is experiencing high load` is how Claude Code prompts you to change models when one model is under particularly high load. A typical form is:

```text
Opus is experiencing high load, please use /model to switch to Sonnet
```

On Fable models, the message names Fable. Sessions that the Claude Desktop app runs, such as the Code tab or Cowork, use different wording, and there you switch with the app's model picker:

```text
Opus is experiencing high load. Switch to Sonnet.
```